A product designer has a mockup sent to every session of a Claude Managed Agents deployment, and he looks for a caption or name stored alongside the picture. The `anthropic_beta_deployments` data source of the Anthropic Terraform provider has no such field on the block. An `image` block under `items.initial_events.user_message.content` has a single read-only attribute, `source`, which is the source of the image data.

The path is `items.initial_events.user_message.content.image.source`, and nested beneath it are `base64`, `file` and `url`. A `document` block in the same content array differs, because it has `context` and `title` in addition to `source`. Both block types are part of the user message in `initial_events`, the list of events sent to each session immediately after creation, and the same array also has a `text` block type.